`platform_workspace_updated` is an activity type in the feed of Anthropic's Compliance API, which is read with `GET /v1/compliance/activities`. An activity of this type records that a workspace was updated. Its `workspace_id` field is the tagged ID of that workspace. An optional `updates` array describes the changes, and every entry in it has three fields: `type` names the workspace field that changed, `previous_value` is the value immediately before the change, and `current_value` is the value immediately after it. Both values are strings.